**Code review: an MDM profile for Claude Desktop bootstrap with Entra ID**

The change under review points devices at a bootstrap server, the HTTPS endpoint that returns each user's Claude Desktop configuration. The profile is deployed through machine-wide device management. The bootstrap keys it sets are below, with `bootstrapOidc` written as one JSON string, as MDM profiles require:

```json
{
  "bootstrapUrl": "https://config.example.com/bootstrap",
  "bootstrapOidc": "{\"clientId\":\"CLIENT_ID\",\"issuer\":\"ISSUER_URL\",\"scopes\":\"\"}"
}
```

**1. Empty `scopes` (blocking).** The attribute is required. Leaving it blank is the likely cause of `AADSTS900144` on Entra, or of `invalid_request: scope`.

**2. The proposed fix, `api://CLIENT_ID/.default` (blocking).** That form is the likely cause when silent refresh fails with `AADSTS90009` after about an hour. Please use the bare-GUID `CLIENT_ID/.default`.

**3. "Should I add `inferenceProvider`?"** No. With bootstrap, the server's response supplies it, so the profile can omit it.

**4. The companion server change that returns `trustBootstrapDelivery: true`.** Drop it, because it has no effect. Claude Desktop honors `trustBootstrapDelivery` and `bootstrapHeadersHelper` only from an MDM profile or the local configuration file, and it ignores both in a bootstrap response.

**5. Do we need `trustBootstrapDelivery` in the profile instead?** Not for this fleet. The key, a boolean added in version 1.26832.0, skips the consent prompt for delivered settings such as sign-in addresses, inference endpoints, helper scripts and connectors. Because machine-wide management sets `bootstrapUrl` here, the prompt is already skipped when the key is unset, and users would be asked only if we set it to `false`. A device that got its URL another way still prompts while the key is unset.